`JsonField<T>` is the type that the Anthropic Java SDK uses to represent fields, in place of a plain `T`. It brings three benefits. It allows use of undocumented Claude API functionality, it lets the SDK validate an API response against the expected shape lazily, and it represents an absent value differently from a value that is explicitly null.